**Four offerings, classified**

Promptable offerings on Claude Platform leave both instructions and output open, and non-promptable offerings reliably limit at least one of them. Four examples show the range:

- **Coding assistant (promptable):** people ask for anything and get the code Claude writes.
- **Meeting recap (non-promptable):** instructions are limited, because you write them and people get a summary.
- **Shopping assistant (non-promptable):** output is limited, because people ask in their own words and get only your listings.
- **Fraud check (non-promptable):** both are limited, because people make a purchase and see "approved" or "declined."